**Finding the cause when a failed MCP tool call doesn't explain itself**

If the API that an MCP server depends on goes down, the tool result may reveal nothing about it. A developer testing a room booking server in the MCP Inspector would see only "Error executing tool find_available_rooms". The useful line, "All connection attempts failed", is written to the server's log. Where to read that log depends on how the Inspector runs: command-line users find it in the terminal, and browser users open the Console tab.